**Q: Which official Zoom pages does the Android Meeting SDK skill point to? I need the docs and the API reference.**

The `zoom-meeting-sdk-android` skill, in the partner-built Zoom plugin of anthropics/knowledge-work-plugins, names two external pages under its Key Sources heading:

- Docs for the Zoom Meeting SDK for Android: https://developers.zoom.us/docs/meeting-sdk/android/
- API reference: https://marketplacefront.zoom.us/sdk/meeting/android/index.html

Note that the two live on different hosts: the documentation is on developers.zoom.us, while the API reference is on marketplacefront.zoom.us. The same list has a third entry inside the plugin itself, a broader guide linked as `../SKILL.md`.